# Questions and answers: monitoring scheduled deployments

Scheduled deployments in Claude Managed Agents (beta) start agent sessions on a cron schedule. They expose two signals: the deployment's lifecycle state, and deployment runs, which record trigger attempts. Some problems appear in only one of them.

**Do I have to poll to learn that a deployment was paused or archived?**
No. Pausing, unpausing and archiving each emit a webhook event, so your application can respond when the event arrives. The outcome of each scheduled run is delivered by webhook as well.

**Can a schedule end without leaving a failed run behind?**
Yes, when the agent is removed. Archiving the agent archives its deployment within that operation. Deleting the agent has a delayed effect: the next scheduled trigger notices that the agent is gone and archives the deployment. No deployment run is written either way, so an alert built only on failed runs will miss both.

**Can runs keep failing while the deployment stays unpaused?**
Yes. One case involves async tools. If the deployment enables them and a run's session can't use them, that run ends in `session_creation_rejected_error` and the schedule stays on. For repeated failures, turn them off, as in this Python SDK call:

```python
client.beta.deployments.update(
    deployment.id,
    async_tools={"type": "disabled"},
)
```

**Does that error always point to async tools?**
No. On Claude Platform on AWS, a retired model causes the same `session_creation_rejected_error` on every scheduled trigger while the deployment remains active. The fix there is to update the agent and then move the deployment to the agent's latest version.